Mark Greatrex, president of Cox Communications, said in Anthropic's June 25, 2026 Q&A that he has become much more discerning about the values of the large language model (LLM) partners Cox works with. When he looks at the candidates under consideration, he asks who is going to shape and steer a path to the responsible use of AI. "Anthropic comes to the fore," he said, adding that this matters enormously to Cox as a family-owned business focused on doing good.